**Q: Want June's `anthropic_access` events only. Date filter? Paging?**

Both work as they do for the rest of the Compliance API Activity Feed, which is where Access Transparency delivers these records of Anthropic staff viewing your covered content. Filter dates with `created_at.gte` for the start and `created_at.lt` for the end:

```bash
curl --fail-with-body -sS -G \
  "https://api.anthropic.com/v1/compliance/activities" \
  --data-urlencode "activity_types[]=anthropic_access" \
  --data-urlencode "created_at.gte=2026-06-01T00:00:00Z" \
  --data-urlencode "created_at.lt=2026-07-01T00:00:00Z" \
  --data-urlencode "limit=50" \
  -H "x-api-key: $ANTHROPIC_COMPLIANCE_ACCESS_KEY" \
  -H "anthropic-version: 2026-10-21"
```

Pagination is shared with the feed too, and so is the response envelope, which carries `has_more`, `first_id`, and `last_id`. These events need no special paging or envelope handling.